**Tracing a flagged message back to our own logs**

*We log every Messages API response. When an Enterprise Frontier Safeguards case arrives, what do I join on? And what's `derived_data_object_keys`?*

Join on `transcripts[].item_id`. It holds the `id` of the Messages API response, such as `msg_01XFDUDYJgAACzvnptvVoYEL`. Don't depend on `transcripts[].user_profile_id`, which identifies the user profile that sent the message: Anthropic can omit that key even when you sent a user profile.

`derived_data_object_keys` lists the object keys of any extra files that Anthropic adds about the Safety Case. With no extra files, it's an empty list:

```json
"derived_data_object_keys": []
```

Enterprise Frontier Safeguards is in beta, and a later `schema_version` can add fields.